After you register an OpenTelemetry collector with the Claude API, a status of 200 confirms success, and the body describes the new record. It identifies the record (`id`, `type`, `display_name`), says where spans go (`endpoint_url`, `header_names`), shows configuration and status (`workspaces`, `traces`, `state`, `delivery_health`), and gives timestamps (`created_at`, `updated_at`). That response to Create a Telemetry Destination is an object whose `type` value is `"telemetry_destination"`.